**The redocly-lint-rules skill (Redocly plugin for Claude)**

`redocly-lint-rules`, included in the Redocly plugin in the Claude marketplace, implements a Redocly CLI lint rule for a user. The rule goes either in the user's `redocly.yaml` or in a custom plugin. It can target an OpenAPI, AsyncAPI, Arazzo, Overlay, OpenRPC or GraphQL description. One case for using the skill is when the user wants a convention enforced.